**`refusal` and `schema_enforcement_failed` in Resumable Messages**

`refusal` and `schema_enforcement_failed` are two `stop_reason` values to check for when a response has no `available` resumption token in Resumable Messages, a Claude API beta. With `refusal`, do not run the response's tool calls. `schema_enforcement_failed` is rare and asks for more: discard the response, and do not run its tool calls either.